Fast mode in Claude Managed Agents is turned on by passing the agent's model as an object with a `speed` field:

```json
{"id":"claude-opus-5-5","speed":"fast"}
```

According to the launch-your-agent skill's API reference, it works only on Opus 5.5, Opus 5 and Opus 4.8. The object form accepts two further settings. One is `effort`, with values from `low` up to `max`. The other is `inference_geo`, which takes `"us"` or `"global"` and applies to Claude 4.6 and later models.